A Braze marketer who wants Claude to answer questions about campaigns relies on tools that get a campaign list, campaign details, and a campaign data series. Their exact names are `get_campaign_list`, `get_campaign_details`, and `get_campaign_dataseries`. These campaign tools appear on the tool list of the Braze connector, which the Claude marketplace shows at claude.com/marketplace/plugins/braze.